When a company expects to own what an employee, consultant or contractor creates, the wording that transfers those rights gets examined ahead of the other IP clauses. That ordering covers employment and consulting agreements, SOWs (statements of work), work-for-hire contracts, and anything else where the counterparty's IP in work product should be assigned to the company. It comes from the assignment gap check, which is Step 2 and the top-priority step of `ip-clause-review`, a skill in the `ip-legal` plugin of Anthropic's claude-for-legal repository.